**Can the Claude API try a different model for me when a request gets refused?**

*I'm new to the platform. Before I write my own "refused, so call another model" loop, is there something built in?*

Yes, it's called server-side fallback. You set the `fallbacks` parameter on your request and send the beta header `server-side-fallback-2026-07-01`. The Claude API then retries a refused request on another model and returns one response. The feature is in beta on the Claude API and on Claude Models on Google Cloud (Anthropic managed), for supported models such as `claude-opus-5-6` and `claude-sonnet-5-6`. Only a refusal from a safety classifier triggers the fallback, so rate limit and overload errors still need your normal retry handling. Some refusal categories are never retried.